**Decision guide: where to take an API integration question**

Anthropic's October 27, 2025 article "How to integrate APIs seamlessly" offers two tools. Claude.ai is a free web interface that works from any browser, desktop or mobile device. Claude Code is an agentic terminal tool that analyzes a whole codebase and generates clients and authentication flows matching its existing patterns. The article's recommendations sort by situation.

**The team is still evaluating an API.** Use Claude.ai. The article recommends it for assessing new APIs and understanding their authentication requirements.

**The team has documentation but no error handling plan.** Use Claude.ai before implementation. Paste the documentation, or use web search, and ask for "integration risks ranked by likelihood." According to the article, the answer surfaces rate limit thresholds, required headers and field-level nullability.

**The question concerns how one vendor's API behaves.** Claude.ai's web search supports that research, and its browser interface supports sharing an approach with teammates.

**The team needs boilerplate client code or a comprehensive test suite.** Use Claude Code.

**An authentication flow is complex and spans multiple files.** Use Claude Code.

**The change touches configuration files, environment variables or CI/CD pipelines.** Use Claude Code, whose terminal integration the article describes as essential for this work.

When the answer is Claude Code, the article's setup takes two commands. The first installs it, and the second starts it inside the project:

```
npm install -g @anthropic-ai/claude-code
claude
```